Migrating a channel, its members, chat messages and message reactions in Zoom Team Chat takes a separate write scope for each. In that order, they are `team_chat:write:migrate_a_chat_channel:admin`, `team_chat:write:migrate_channel_members:admin`, `team_chat:write:migrate_chat_messages:admin` and `team_chat:write:migrate_chat_message_reactions:admin`. Looking up migrated IDs uses `team_chat:read:migrated_users:admin` for users and `team_chat:read:migrated_channels:admin` for channels. Every one of these granular OAuth scopes ends in `:admin`, and they make up the Chat Migration table in the Zoom plugin of `anthropics/knowledge-work-plugins`.